Any `clear_thinking` configuration with a `keep` value other than `"all"` works against the cache of the advisor tool, the beta Claude API feature that lets an executor model consult a higher-intelligence advisor model. The advisor reads a quoted transcript of the conversation, and this context editing setting shifts that transcript on each turn. The cache enabled by the tool's `caching` option then misses. The damage is limited to cost, because the quality of the advice stays the same. Setting `keep: "all"` holds the transcript steady and preserves the advisor's cache.